**The UI5 Modernization plugin: what it upgrades and how**

UI5 Modernization is a plugin listed on the claude.com plugin marketplace. Its listing describes it as a complete toolkit for modernizing SAPUI5 and OpenUI5 applications, which the listing also refers to as UI5 apps.

At its center is a structured workflow of five phases with a fixed target. The workflow upgrades a UI5 app to manifest version 2.0.0 with a minimum framework version of 1.136.0. To get there, it covers five areas of the application:

1. test infrastructure
2. manifest and component configuration
3. module system globals
4. deprecated API replacements
5. CSP compliance

Two features of the workflow concern what a developer is left with afterward. Each phase commits separately, so that changes are easy to roll back. Once the workflow finishes, a final report documents any issues that require manual attention.

Alongside the workflow, the plugin includes 19 specialized fix skills. A fix skill is aimed at a specific category of UI5 linter rules, and the UI5 linter plays two roles in every one of them. The skill uses the linter for detection, meaning finding the problems in its category, and uses it again for verification. The same tool that locates an issue therefore also serves as the check on the skill's work.